Azure logging, used to record Claude activity in Microsoft Foundry, is configured within the customer's own Azure subscription. Switching it on does not widen who can see the customer's content. Microsoft and Anthropic gain no access through logging beyond what is necessary for billing and for operating the service. Azure Log Analytics is the Azure service for querying and analyzing the resulting request/response logs.